**Autodesk Product Help: a documentation plugin on the Claude marketplace**

Autodesk Product Help is a plugin listed on the Claude marketplace at claude.com. Its one-line summary states its purpose: "Securely access Autodesk's help documentation." The plugin is built on a component called the Autodesk Product Help MCP Server, which is the part that links AI agents to the documentation and supplies the tools those agents use.

The marketplace listing describes what the server reaches and how widely. According to the listing, the server connects AI agents directly to Autodesk's official product documentation, and this connection enables "accurate, real-time answers across 110+ products." The material involved is therefore Autodesk's own help content, and the claimed coverage runs to more than 110 products.

The listing also describes the kind of access on offer. It calls the server "a secure, read-only interface." Read-only means that the interface is for reading content rather than changing it. Within that limit, the listing names three things AI tools can do with trusted Autodesk help content:

1. Search it.
2. Navigate it.
3. Retrieve it.

Two tools come with the Autodesk Product Help MCP Server. A tool here is a named function that the server makes available to an AI agent. Their names are:

```
get_available_products
search_help_content
```

The descriptions of the server as secure and of its answers as accurate and real-time are the listing's own claims.